To analyze a user's PowerPoint template and generate a new skill from it, Claude is directed to a workflow written inside an existing skill in Anthropic's anthropics/financial-services repository. Claude obtains the full instructions for that workflow by using `skill: "ppt-template-creator"`, and it then follows them. The skill being loaded is called ppt-template-creator, and the direction to load it comes from `ppt-template`, a slash command in the repository's financial-analysis plugin.